anthropic.skilljar.com, Anthropic's old course site, closes in early December. After the closure, users won't be able to sign in there, view their course history, or download certificates. Two things should be done before that date: import the history into Claude Academy, Anthropic's learning site, and save copies of any certificate PDFs worth keeping.